"plant profile, confirmed by <name> on <date>" is the citation that an estimator sees on the internal cost sheet for a rate that a named person gave on a date and that was approved at onboarding, as recorded in the rates file. That rate has the same standing as a value set in an `MFG_*` variable. Unlike a provisional placeholder rate, it needs no "not confirmed" label and appears on neither the assumptions nor the gaps list. The rule belongs to quote-build, a skill in Anthropic's Claude for Manufacturing plugin.